**We saw a `billing_error` and figured every tool call would freeze. Some kept running, and one got denied. Bug?**

No. On the primary thread of a Claude Managed Agents session with async tools (beta), new calls can still run after a `billing_error`, but the `auto` permission policy can deny a call because of that error.

Calls can also run after a `tool_use_limit_reached_error`, a `compaction_limit_reached_error`, or another `exhausted` error from a model request. (An `exhausted` error is a `session.error` event whose `retry_status` has the type `exhausted`.) At all of these stops, your next message leaves the scripts open, and the agent can read it before they end.